Getting from a topic to a PowerPoint presentation takes three steps in the workflow that one Claude marketplace listing describes. The starting input is a subject named by the user, the middle step is the generation of slides on that subject by the plugin, and the last step is an export to PowerPoint that the user can perform. That workflow belongs to SlidesGPT, a plugin that makes presentations with AI.